**Can Claude Mythos Preview hit the schema compilation 429, or is that a later-model thing?** *I heard the compilation rules don't cover older models, so I planned to drop our handling for it.*

Keep the handling. In Anthropic's structured outputs schema rules, "Schema compilation" and the order of properties in "Property ordering" describe only models later than Claude 5.5, but the 429 error applies to all models.

Claude Mythos Preview and models numbered 5.5 or lower follow their own behavior. The Claude API compiles each schema into a grammar and caches it for 24 hours from last use. These models write properties in the order that your schema lists them, required or optional, and can't return to a skipped optional property after writing a later one.